**I need to follow who gets link access to a Smart Report. Does one event cover that, or several?**

A single Compliance API activity covers it: `claude_insights_report_sharing_updated`, returned by `GET /v1/compliance/activities`. It records that someone changed who a Smart Report is shared with. That someone is an organization admin or the delegate who ran the report, a member the organization allowed to run reports on a limited scope. Sharing has two parts. One is the set of organization members who may open the report by link. The other is whether those members may open the rendering that attributes findings to individual members, which `attributed_view_allowed` reports as it stands after the change. The optional `added_account_ids` and `removed_account_ids` arrays list the members who gained or lost access.